From memory, Dana typed an import line into her Go subtitle-cleanup tool, stopped at the repository name, and could not work out where the helper for passing a key lives.

The Anthropic Go SDK, the library for calling the Claude API from Go, has a module path that ends in `/v2`. That suffix belongs in the install command and in the imports:

```bash
go get github.com/anthropics/anthropic-sdk-go/v2
```

```go
import (
	"github.com/anthropics/anthropic-sdk-go/v2" // imported as anthropic
	"github.com/anthropics/anthropic-sdk-go/v2/option"
)
```

Although the last path element is `v2`, code refers to the package as `anthropic`, as in `anthropic.NewClient`. Functional options, which are function calls passed as arguments to configure the client, sit in the `option` package beneath the same path. `option.WithAPIKey` is the helper Dana was looking for:

```go
client := anthropic.NewClient(
	option.WithAPIKey("my-anthropic-api-key"),
)
```

The library needs Go 1.25 or later.